Plan mode in Claude Code is normally for exploring a codebase before changing it, but it behaves differently in interactive terminal sessions with bypass permissions available. In those sessions, Claude can edit files and run most shell commands in plan mode without a permission prompt. By default, two controls still apply: your explicit ask rules and the critical-path removal check, which concerns removals such as `rm -rf /`.